The browser use tool handles tasks inside webpages, and Claude Opus 4.8 supports it on Claude Platform under the identifier `browser_toolset_20260801`. It is offered in addition to computer use, which the same model supports through the `computer_toolset_20260801` toolset and the `computer_20251124` tool version. The two toolset names share the suffix `20260801`, so the prefix, `browser` or `computer`, is what tells them apart.